"Tool use with the Messages API" is a Claude Academy course, hosted at academy.claude.com, for developers who already have tool use working in their code. Tool use means that Claude calls a tool the developer defined, the developer's code runs it, and the result returns to Claude. The course takes that working setup and teaches how to make it reliable, responsive, and cheaper to run. It then shows how to add the tools Anthropic provides, such as code execution and web search.